# Worked example: estimating monthly Claude Code Review spend

A team wants a monthly figure before turning on Claude Code Review widely. No flat per-review price exists to look up, because each review's cost follows the review level, the size of the change, the complexity of the surrounding code, and the number of candidate issues needing verification. The team measures its own pull requests in a small pilot.

**The pilot.** The team sets a monthly spend limit, then enables Code Review on a few representative repositories. For **Review runs**, the per-repository setting that controls when reviews start, it can use **Once after PR creation** (a review on open, reopen, or ready for review) or **Manual (@claude review)** (no reviews on open or push).

**The reading.** After several reviews, the team opens claude.ai/analytics/code-review and selects the week or month when most pilot reviews ran. The **Repository breakdown** table lists **Avg $/run** for each repository: the estimated average cost, before credits, of the reviews Claude posted. Call one repository's value A.

**The arithmetic.** Suppose that repository opens 40 pull requests a month, with a typical 3 pushes each.

- Base estimate: A × 40 pull requests = 40A per month.
- With **After every push**, which reviews each push: A × 40 × 3 = 120A per month.

A is not a constant. A repository's average moves with the size of its pull requests and with the review level chosen.